**Is 413 the right status for an "out of storage" alert?**

*Ops person here. I set a pager rule that fires on HTTP 413 from the Claude Files API, assuming that means our organization's storage is full.*

That rule watches the wrong code. On the Files API, 413 is the "file too large" error, and it means that one file exceeded the 500 MB per-file maximum. It says nothing about how much your organization has stored in total.

Reaching the organization-wide limit of 1 TB produces a "storage limit exceeded" error with status 400. Because 400 is also returned for invalid file names, file type mismatches, non-downloadable files and files that exceed the context window, the status alone won't identify full storage. Your alert has to tell those cases apart.